Lena is learning a colleague's codebase with Claude Code. Twenty minutes ago Claude read the authentication module and chose one approach over another, and she wants to hear the reasoning again. She is also curious about a billing file that nobody has opened in this session.

The `/btw` command, which asks a side question without adding to the conversation history, fits the first wish only. A side question sees what is already in the conversation: her messages, Claude's replies, and the tool results gathered so far. That covers code Claude has read and decisions made earlier.

```
/btw why did you pick that approach for the authentication module?
```

The billing file is out of reach, since `/btw` has no tool access and answers only from what is already in context. For something new, Lena should use a subagent, which has tools.